A Claude Security GitHub Action job that times out can be fixed in several ways. Raise `timeout-minutes`, which can be at most 360; on Amazon Bedrock, also raise `role-duration-seconds` and the role's maximum session duration. Alternatively, raise `scan_agents`, the number of scan agents that may run at once. Lowering `scan_effort` or `change_scan_effort` is another remedy, and so is setting `suggest_patches: false`, which leaves out suggested fixes.